**What is Zite in the Claude marketplace? I saw the name and had no idea what it was for.**

Zite is a plugin listed in the Claude marketplace on claude.com, at `https://claude.com/marketplace/plugins/zite`. Its tagline reads "Manage and query your Zite data", so it is aimed at people who keep data in Zite and want to work with that data through Claude. The listing page carries an "Add to Claude" link, which opens in a new tab. Below the link, the page gives a one-sentence description of the plugin and the names of the tools it provides, such as `query_records` and `create_table`.